**Q: What are the prompt caching rates for Claude Opus 5.6? I need separate numbers for putting something in the cache and for reading it back.**

Claude Opus 5.6 has three caching prices, each per million tokens (MTok). A 5-minute cache write costs $5 / MTok, a 1-hour cache write costs $8 / MTok, and a cache read costs $0.20 / MTok. For comparison, ordinary input on this model is $4 / MTok, so both kinds of write cost more than plain input, while a read costs 5% of it. These figures are specific to Opus 5.6, and the price of a cache read differs on other Claude models.